**Background Bash commands and monitors after a session ends**

A background Bash command or a monitor that was active when a Claude Code session ended will not be running when you come back to that session. Getting it back takes a request to Claude to launch it once more. This holds for both ways of returning to a previous session, `claude --resume` and `claude --continue`, since neither one relaunches that background work.